When a user revokes one specific session, the Claude Compliance API logs the event in the feed returned by `GET /v1/compliance/activities`. The record says who acted through `actor`, and it can include an `id`, a `created_at` value, and the nullable `organization_id` and `organization_uuid`. Beyond those and the `type` field, it holds nothing event-specific. To find these records, look for activities whose `type` is `session_revoked`; the matching schema in the response `data` array is the `SessionRevoked` object.